A maintainer marks an attribute of Anthropic's Terraform provider as sensitive and is puzzled that the compatibility report mentions a planned update and says nothing of sensitivity.

That is a known limit of `tfcompat`, the tool in anthropics/terraform-provider-anthropic that compares an OLD and a NEW provider build. It cannot detect that an attribute became sensitive; the finding is a planned update instead. Similarly, a failure tied to no file or resource has no location and is reported as one finding for the whole workspace.

Some changes go undetected altogether:

- how NEW plans a configuration that OLD validates but refuses to plan, such as one for an imported resource
- a destroy that OLD refuses
- type changes on computed data source attributes
- type changes on resource attributes that OLD holds only as null